**A shared HTTP wrapper that adds a workspace header to Claude Tag requests**

Say a company's internal HTTP wrapper stamps a Claude Platform workspace onto all outgoing calls, including those to the Claude Tag API (beta, for Claude Enterprise organizations only). The call still acts on the organization to which its Enterprise Admin API key belongs, and nothing in the request names that organization. Claude Tag resources sit in no Claude Platform workspace, so the API ignores the stamped header, `anthropic-workspace-id`.